**Cowork and plugins for teams across the enterprise (February 24, 2026)**

Anthropic's announcement "Cowork and plugins for teams across the enterprise," dated February 24, 2026, introduced updates meant to help enterprises customize Claude to the way they work. Plugins, which Anthropic says turn Claude into specialized agents for each role and department, could now be distributed through private marketplaces inside an organization. The release also made plugins easier to build and customize, gave admins more control over marketplaces and connectors, added plugins and connectors for a wider range of job functions, and let Claude work across Excel and PowerPoint.